**Where in the Console does the Claude Code metrics key come from?**

*First week on this. I need daily Claude Code numbers for our Claude Platform org and was told to "get an admin key." From where, and will it cover everything?*

Daily Claude Code numbers come from the Claude Code Analytics API, which belongs to the Admin API. It authenticates with a Console Admin API key, recognizable by the form `sk-ant-admin01-...`. An organization admin creates that key on the Admin keys page in the Claude Console: https://platform.claude.com/keys/admin-keys.

It won't cover everything. A Console Admin API key cannot call the Claude Enterprise Analytics API, which is a separate API for Claude Enterprise organizations and takes an Analytics API key created in claude.ai.